**Questions to ask before relying on Claude Cowork away from your desk**

Claude Cowork is a session-based way of working in Anthropic's Claude, offered alongside Chat. The answers below reflect what Anthropic stated in its changelog on July 7, 2026, when it extended Cowork to web and mobile.

**Which plan are you on?** Anthropic said that the Max plan came first and that more plans would follow. It described the rollout as taking several weeks, so availability at that time depended on both the plan and the stage that the rollout had reached.

**Do you need a task to run while you are disconnected?** Cowork's remote sessions cover this case. A scheduled task runs even if every one of your devices is offline, so no computer or phone has to be left connected for it.

**Are you comfortable with a beta?** Remote sessions were released in beta, and that status applies to the scheduled-task behavior that comes with them.

**Do you split your work between Chat and Cowork?** According to Anthropic, the two now share a home. Projects and artifacts from Chat and those from Cowork are kept together in one place.

A Max subscriber who wanted tasks to run with no device online was in the first group that the July 2026 rollout was set to reach.